**What a design system is in Claude**

A design system in Claude is a record of how a brand looks: its colors, typography, components, and layout patterns. Once one exists, Claude applies it to every new design and deck. Claude builds the record by extracting these elements from assets that a person provides, such as codebases, slide decks, or other design references.

The version that standalone Claude Design (at claude.ai/design) generates from uploaded assets shows what the four parts usually contain:

| Part | Typical contents |
|---|---|
| Color palette | Primary, secondary, and accent colors |
| Typography | Font families, sizes, and weights |
| Components | Buttons, cards, navigation elements, and other reusable UI patterns |
| Layout patterns | Spacing, grid systems, and page structures |

Design systems are a beta feature of the Pro, Max, Team, and Enterprise plans, and the starting state depends on the plan. Pro, Max, and Team have them on by default. Enterprise keeps them off until an owner turns on Design systems in Organization settings > Artifacts. Standalone Claude Design has its own separate setting.

Setup is a job for a designer or brand owner. On Team and Enterprise plans that person does the work a single time, and everyone's work picks up the design system afterward. Two organizational conditions apply on those plans: Design systems has to be on for the organization before setup begins, and an owner may limit who can publish a design system or set the default.